# How to collect or switch off OpenTelemetry spans from Anthropic.GoogleCloud (C#)

These steps follow the tracing behavior introduced in version 0.2.0 of Anthropic.GoogleCloud, the Google Cloud package of the Anthropic C# SDK. That version, released on 2026-10-14, added OpenTelemetry tracing to the client as a native feature. A span is OpenTelemetry's record of a single operation, and a tracer provider is the object in an application that is configured with the sources from which spans are collected.

## Collect the SDK's spans

1. Check the package version. Native tracing arrived in 0.2.0.
2. Find the place where the application configures its tracer provider.
3. Add this source to the provider, including the trailing asterisk:

```text
com.anthropic.sdk.csharp*
```

Adding that name to the tracer provider was the step that the 0.2.0 release gave for receiving the SDK's spans.

## Disable tracing

Version 0.2.0 offered two ways to turn the feature off, and either one was enough. The first was to initialize the client with this setting in C#:

```csharp
OpenTelemetry = false
```

The second was to set a variable:

```text
ANTHROPIC_OPEN_TELEMETRY=false
```

The two spellings differ and are easy to mix up. The client setting is written `OpenTelemetry`, as one word in mixed case, while the variable is written in capitals with the `ANTHROPIC_` prefix and an underscore between `OPEN` and `TELEMETRY`.

## When expected spans are missing

Check three things in order: that the application uses a version of Anthropic.GoogleCloud with native tracing, that `com.anthropic.sdk.csharp*` is registered with the tracer provider, and that neither disabling option is in effect.